Responding to alerts, writing NRQL queries, debugging Kubernetes, analyzing cloud costs and investigating APM performance can all be done from the terminal with one Claude Code plugin, as that plugin's marketplace listing claims. The plugin that offers this set of tasks is called New Relic, and its entry in the Claude plugin marketplace states that it relies on New Relic telemetry data.